**The `schedule` trigger with the Claude Code GitHub Action**

A `schedule` trigger, paired with a `prompt` input, runs the Claude Code GitHub Action on a cron schedule. Two GitHub limits apply. Scheduled workflows run only from the default branch, and in public repositories GitHub disables the schedule after 60 days without repository activity. This trigger fires at 09:00 UTC each day:

```yaml
on:
  schedule:
    - cron: "0 9 * * *"
```